Resuming makes sense only if the Claude API stopped for your tools and you have results to return, so Python code checks both before continuing a turn that mixes server and client tools. Below, `messages` and `tools` are the values from the first request, `response` is its reply, and `tool_results` holds your `tool_result` blocks:

```python
if response.stop_reason == "tool_use" and tool_results:
    history = [
        *messages,
        {"role": "assistant", "content": response.content},
        {"role": "user", "content": tool_results},
    ]
    continuation = client.messages.create(
        model="claude-opus-5-6", max_tokens=4096, tools=tools, messages=history
    )
```

A deferred server tool runs during this Anthropic Python SDK `client.messages.create` call.